When a GitHub integration is enabled for an organization, the Compliance API feed (`GET /v1/compliance/activities`) can show whether it was on beforehand. That earlier state is in `previous_enabled`, which is null for an integration that had never been configured, and the resulting state is in `enabled`. These optional fields appear on the `claude_github_integration_created` activity along with an optional `attestations` array. The record of disabling an integration, `claude_github_integration_deleted`, may carry the same two state fields.